**The filter `block.type not in ("thinking", "redacted_thinking")`**

This Python condition strips reasoning blocks from assistant turns that are reinserted after a `compaction` block, the summary produced by the Claude API's beta threshold compaction. Those `thinking` and `redacted_thinking` blocks were generated while the whole history was present. Once a summary stands in for that history, they fail the prefix check on models with preserved thinking, and a failed check can return a 400 error.

```python
content = [
    block
    for block in message["content"]
    if block.type not in ("thinking", "redacted_thinking")
]
```